# How to send a short-lived gateway token from Claude Code in an extra header

Some gateways expect a short-lived token in an additional HTTP header. Claude Code v2.1.341 or later can produce that header through the `customHeadersHelper` setting, which is unset by default.

**1. Confirm that the key applies.** Sessions that get their provider from Claude Desktop's configuration or from the Enterprise Admin Console ignore it.

**2. Write the command.** It must print a JSON object whose values are all strings:

```json
{"X-Workspace-Token": "abc123"}
```

Have it exit with code zero and finish within 30 seconds. Leave out `Authorization`, `Host`, `x-api-key`, `If-*` and `anthropic-*` headers. A nonzero exit, a longer run, or any of those header names are examples of what makes the command fail.

**3. Register it in user or managed settings.** The value is an absolute executable path or a shell command line:

```json
{
  "customHeadersHelper": "/usr/local/bin/gateway-headers.sh"
}
```

If managed settings set `ANTHROPIC_CUSTOM_HEADERS`, Claude Code ignores a `customHeadersHelper` defined outside managed settings. A command placed in the same managed settings file or MDM policy as `forceLoginGatewayUrl` takes precedence over server-managed settings.

**4. Know where the headers travel.** Claude Code attaches them to model requests, and that includes model requests that don't go to your gateway. When the key is set in a managed settings file or MDM policy, Claude apps gateway requests such as sign-in carry them as well. Other traffic, such as MCP, WebFetch, plugin marketplace and telemetry requests, goes without them. Any request that carries the headers doesn't follow redirects.